Instructors at a language school can already enter lessons as participants through the school's iPhone app. Mei, the developer, now has to let an instructor open the lesson as its host, and she wonders what her server must supply.

According to the iOS Join/Start Pattern in the Zoom plugin for Claude, part of its Meeting SDK skill in the anthropics/knowledge-work-plugins repository, hosting differs from attending in what the backend provides. An attendee's app requests a short-lived signature and calls join. For a host, the backend provides two things: the host's `ZAK` and a role-aware signature. The iOS app then calls the start path with the host token.

Mei's work therefore begins on the server, which has to return both items to the instructor's app. The app uses the start path for instructors and keeps the join call for students.